**Q: Our host app already manages a plugin's MCP connections. We still want that plugin's skills and hooks, but not a second pass over its MCP config. Possible in the TypeScript Agent SDK?**

Yes. Version 0.3.172 of the Claude Agent SDK for TypeScript let the `plugins` option accept `skipMcpDiscovery: true` per plugin. With it set, skills and hooks load from the plugin path without the engine re-reading the plugin's `.mcp.json`, its MCP configuration file.

The flag is meant for your situation: a host that manages a plugin's MCP connections itself. Because it applies per plugin, add `skipMcpDiscovery: true` only to the entries in `plugins` whose MCP connections your app handles, and leave it off the others. It needs 0.3.172 or later.